A mapping company checks each aerial photo's token cost before asking Claude to describe it. The team treats a returned number as proof that the photo is acceptable. Then some photos that passed the check fail when the real request goes out.

The two results do not conflict. The Claude API's Token counting endpoint estimates what an image costs in tokens from its dimensions, and it does not fully process the file. A successful count therefore gives no assurance that the photo is within the request limits of the Messages API, which can still reject it at send time. The team can keep counting for cost estimates, but the code that sends the Messages request needs its own handling for rejected images, even for photos that counted without trouble.